Midway through a conversation with Claude Code, mobile developer Sam opens `.mcp.json`, the project file that lists MCP servers (providers of extra tools), and adds a new entry. He saves, checks `/mcp`, and the new server isn't there.

Claude Code reads `.mcp.json` when a session starts, so an edit made during a session has no effect yet. Sam needs to exit and restart the session.

Should the server still be absent afterward, the entry may be malformed. Claude Code skips a malformed entry and keeps loading the others, so one server can go missing while the rest work. From his shell, Sam runs:

```bash
claude mcp list
```

The output includes a parse warning that names the offending field. He corrects that field and restarts the session once more.